The Brand Voice plugin in the Claude marketplace provides three commands:

```
/discover-brand
/generate-guidelines
/enforce-voice
```

`/discover-brand` searches connected platforms for brand materials and produces a discovery report. `/generate-guidelines` generates brand voice guidelines from documents, transcripts, discovery reports or any combination of these. `/enforce-voice` applies brand guidelines to content creation.